# Claude Code: Questions and Answers

**What does Claude Code do?**
It is an agentic coding tool that lives in the terminal and understands a codebase. Through natural language commands, it helps developers code faster by handling git workflows, explaining complex code and executing routine tasks.

**Where are Anthropic's plugins for Claude Code developed?**
Their development takes place in the GitHub repository anthropics/claude-plugins-official, which is separate from the anthropics/claude-code repository.

**Is there a community for people who use Claude Code?**
The Claude Developers Discord, at anthropic.com/discord, serves that purpose. Developers join it to discuss their projects, share feedback and get help.

**What does Anthropic collect when someone uses Claude Code?**
According to the README of anthropics/claude-code, Anthropic collects feedback. That term covers usage data, for which the README gives code acceptance or rejections as an example, along with associated conversation data and any user feedback submitted via `/bug`, the command for reporting issues from within Claude Code.

**What does Anthropic say about protecting that data?**
Anthropic writes that it has "implemented several safeguards to protect your data." The README lists three among them: access to user session data is restricted, retention periods for sensitive information are limited, and there are clear policies against using feedback for model training.

**Where are the full terms?**
Anthropic's Commercial Terms of Service and its Privacy Policy contain the full details, and the README asks users to review both.